A cell biologist holds a table of raw feature counts, and the synthetic chemist down the hall has sketched a molecule she doesn't yet know how to make. They share a coffee and the same question: can an AI system take either job from start to finish?

Anthropic lists both among the uses for the Claude Team plan for scientists. For the biologist, it describes analyzing molecular datasets such as scRNA, WGS, ATAC and MS-Spec from raw feature counts to biologically resolved results, with Claude scaling the analysis and fitting quantitative models on demand. For the chemist, it describes running retrosynthesis, which means planning a synthesis route for a target, on a drawn structure or on SMILES, a text notation for molecules. Each route is reviewed for protecting-group strategy, selectivity and step order, ending in a path from in-stock materials.